**Decision Guide: Which Part of the Anthropic API Request Lifecycle Does Your Question Belong To?**

An application built on Claude follows a predictable path with five phases: request to your server, request to the Anthropic API, model processing, response to your server, and response to the client. Many design and debugging questions become easier once they are matched to a phase.

**"Can my web or mobile app skip my server and call the Anthropic API itself?"**
No. Calls to the API need a secret API key, and a key shipped in client code can be extracted by anyone and used for unauthorized requests. The first phase ends at your own server for that reason.

**"Which component holds the key?"**
Your server does. It receives requests from the app, communicates with the Anthropic API using the securely stored key, and later hands the generated text back to the client for display.

**"Where do I control response length?"**
That choice belongs to the request to the Anthropic API, where you set max tokens, the cap on how many tokens (chunks of text) Claude can generate. Pick a limit appropriate to your use case.

**"Where do I react to why Claude stopped?"**
Handle it when the response reaches your server. The response includes a stop reason, and your application logic can treat different reasons differently.

**"Nothing appears on screen. Where do I look?"**
Walk through the five phases in order. Confirm that the server received the client's request, that it called the API, that a response came back, and that the text was forwarded to the client.